**Q: My reading is that when the build-connector skill has Claude list how a connector can break, the part that matters most is helping the owner spot a failure themselves. Have I got that right?**

Yes. The build-connector skill in Anthropic's Small Business plugin gives a three-point example of how to warn an owner about a custom connector, and it singles out the third point as the important one:

```
  - If work orders ever show as zero and that seems wrong, it's probably this,
    not your data.
```

The first two points cover an expiring token and an API change. The third, according to the skill, teaches the owner to recognize the failure instead of trusting a wrong answer: an unexpected zero probably points to the connector rather than the data.